**Q: I figured `PostToolUse` in Claude Code ran after every tool call, but it misses the failed ones. And can it stop a call?**

`PostToolUse` fires only after a tool call succeeds. Failures go to a different hook event, `PostToolUseFailure`, which fires after a tool call fails. To log both outcomes, attach handlers to both events.

For stopping a call, use `PreToolUse`. It fires before the tool call executes and can block it. A `PreToolUse` command hook can deny a call by printing JSON like this:

```json
{
  "hookSpecificOutput": {
    "hookEventName": "PreToolUse",
    "permissionDecision": "deny",
    "permissionDecisionReason": "Destructive command blocked by hook"
  }
}
```

`EndConversation` calls skip both `PreToolUse` and `PostToolUse`.